A team that wants one set of rules for PR Steward, Claude's agent for GitHub pull requests, keeps those rules in the repository instead of in each person's settings. Two steps are needed: write the rules into a file, and merge that file to the default branch. The rules then shape PR Steward's behavior for everyone in that repository. The path to use is:

```text
.claude/skills/steward/SKILL.md
```